By default, `allow_package_managers` is `false` in a Claude Managed Agents (beta) cloud environment with `limited` networking. Turning it to `true` adds outbound access to a set of public package registries and code hosts, beyond the entries in `allowed_hosts`. Anthropic maintains that set and can change it. Java and PHP name the field `allowPackageManagers`; C# and Go name it `AllowPackageManagers`. One risk applies: when the agent handles untrusted input, a successful prompt injection could copy files out of the sandbox through an allowed host. In Python:

```python
environment = client.beta.environments.create(
    name="python-dev",
    config={
        "type": "cloud",
        "networking": {"type": "limited", "allow_package_managers": True},
    },
)
```